**Where Claude Code prints the `~/.claude.json` trust key**

The trust key, `projects["<path>"].hasTrustDialogAccepted` in `~/.claude.json`, marks an exact folder as trusted when set to `true`. Claude Code prints the exact key for your folder in three places. The debug log line for a skipped subagent hook or inline MCP server contains it. The stderr warning for skipped allow rules contains it too, and so does the `headersHelper not run` line for a skipped helper.